# Pairing session: which messages survive a thread restart?

Two engineers are working on an inventory agent that runs `claude-opus-5-6` on the Claude API. It uses a message thread (an append-only conversation stored by the API) with beta threshold compaction, and a response containing a `compaction` block, the summary of the conversation, has just arrived.

**Ines:** Can I reply to this response and keep the thread going?

**Tomas:** The API never stored it, nor the messages we sent to get it. A continue request from its `id` returns a 404 error. Since a thread is append-only, the summary cannot replace the old turns either. We create a new thread.

**Ines:** So I copy the whole response content into the first message?

**Tomas:** Only the `compaction` block, in an `assistant` message, with nothing before it. Other blocks in that response, such as those from server tools, are dropped.

**Ines:** Our last request carried three `tool_result` blocks with stock counts. If they were not stored, are they lost?

**Tomas:** The summary covers the entire conversation, including the new messages of the request that reached the trigger. Resending them is unnecessary.

**Ines:** I still want the latest exchange in its exact wording.

**Tomas:** Add those turns after the `assistant` message and make the final message a `user` one. If the request ends with an `assistant` message holding anything besides the block, the API might serve it without storing it, and the next continue request gets a 404 error.

**Ines:** Those turns include reasoning blocks.

**Tomas:** On models with preserved thinking, leave `thinking` and `redacted_thinking` blocks out of the turns you add.